**Q: Credit analysis versus risk management in Moody's Credit MCP: same thing under two names?**

They are listed as separate uses with different aims. For credit analysis, the Claude marketplace listing says Moody's Credit MCP gives access to comprehensive credit risk data and research, which are used to assess creditworthiness and to compare risk across issuers and instruments. For risk management, the listing describes monitoring credit risk through forward-looking measures and scenario analysis. The first use centers on assessing and comparing, while the second centers on monitoring. Comparing two issuers falls under credit analysis, and running a scenario to watch credit risk falls under risk management.